A game developer named Aoife is changing her engine code and a separate tools project in the same Claude Code session, having brought the second repository in with `/add-dir`. She wants to look over the changes to each project separately. The command she needs is:

```
/diff
```

Since the week of December 14–18, 2026, `/diff` in Claude Code has a tab for each of the session's repositories, including one added with `/add-dir`. Aoife sees the engine in one tab and the tools project in another. The same update made `/diff` work in sessions started in a folder that holds several repositories, so she can also start a session from the parent folder that contains both projects and run the command there.